**Saypage: an Instagram and web page plugin for Claude**

Saypage is a plugin listed in the Claude marketplace at claude.com/marketplace/plugins/saypage, where it can be added to Claude. The package has two kinds of parts: a connector, also called Saypage, that connects to api.saypage.ai, and a set of skills for Instagram content and marketing.

The listing describes what the plugin does in four areas.

The first is web pages. According to the listing, Saypage builds and hosts pages on the user's own saypage.page address, and it names link-in-bio pages, menus, guides and recipe pages as examples. Those pages can be sent by Instagram direct message (DM) to followers who comment a keyword.

The second is running the account. The listing says that users can manage their Instagram comments, posts and insights from the conversation, and can write Reels, captions, carousels and weekly content calendars.

The third is turning an audience into buyers. Saypage, by its own description, helps turn a Reel's views into customers using three things: a page, a keyword DM and a review of each step.

The fourth is brand income. The listing says that users can get paid by brands with a media kit page built from their real numbers.

Among the skills shown on the listing are these six:

- carousel-post
- comment-replies
- content-calendar
- dm-writing
- funnel-review
- instagram-caption